On a school's classroom PC, an in-house program that joins Zoom lessons keeps failing. The IT technician has been through the usual fixes, and the program's developer asks her to send whatever record Zoom's library wrote about the failure. She doesn't know where on the machine to look.

The program is built on the Zoom Windows Meeting SDK, and the location is given in the "Common Issues & Troubleshooting Checklist" of the partner-built Zoom plugin, kept in the GitHub repository anthropics/knowledge-work-plugins. According to that checklist, the SDK logs to check when a problem persists are in this folder:

```
%APPDATA%\Zoom\logs\
```

Checking these logs is the first of the checklist's five fallback steps for unresolved problems, ahead of enabling debug output and verifying the SDK version. The checklist is based on Zoom Windows Meeting SDK v6.7.2.26830.